Making a parameter optional in a PHP tool for Claude is done by omission. The property is declared under `properties` in the tool's `input_schema` and its name is kept out of the `required` list. This applies to `BetaRunnableTool` definitions for the tool runner (beta) in the Claude API's PHP SDK. A `get_weather` tool with `'required' => ['location']` therefore treats `unit` as optional. To limit that unit to two values, the property lists them under `enum`:

```php
'unit' => ['type' => 'string', 'enum' => ['celsius', 'fahrenheit']],
```